Before running any setup tool, a freelance sound engineer likes to know what it will copy and what it will write to his hardware. He has just connected a new pocket gadget, an M5Stack Cardputer-Adv, and a friend has told him that one command will prepare it. His question is simple: what exactly will happen?

The command is `/maker-setup`, and it belongs to CWC Makers, a plugin in the Claude marketplace that onboards the Code-with-Claude Makers Cardputer. It is meant for a freshly plugged-in Cardputer-Adv like his, and it performs three actions:

1. It clones the build-with-claude repo.
2. It flashes UIFlow firmware.
3. It installs the Claude Buddy app bundle onto the device.

He now knows that `/maker-setup` involves a firmware flash as well as an app installation, and that he does not need to issue separate commands for the clone, the flash and the Claude Buddy install.